**Q: I attach the code execution tool to every Claude API agent by habit. If the model never needs it, it's free to leave there, isn't it?**

It isn't. When an agent loop has no numeric work for the code execution tool to take over, the tool only adds tokens to every request. The Claude Cookbook's cost-optimization guide (August 9, 2026) added it to a Sonnet, medium-effort, cached claims-adjudication agent using this Python definition:

```python
code_exec = {"type": "code_execution_20260120", "name": "code_execution"}
```

Cost per task went from about $0.050 to about $0.058–$0.059, and the pass rate stayed at 10/10 in both trials. The agent paid more for the same result, so check whether your loop has computation to hand off before attaching the tool.